**Answering every tool call and bounding the loop**

No tool call goes unanswered in the orchestrator of Anthropic's orchestration-mode example for the Claude API, a Python SDK agent on `claude-opus-5-6` that offers bash and a Workflow tool for subagent fan-out. Even a call to an unrecognized name gets a reply, flagged as an error. The replies are gathered into a list of `tool_result` blocks carrying `tool_use_id`, `content` and `is_error`, then delivered together as one user message. If a user turn uses up its allowed iterations, the agent returns "(hit the main loop turn limit before finishing)". That cap is the constant `MAX_MAIN_TURNS`.

```python
for _ in range(MAX_MAIN_TURNS):
    ...  # call the API and build tool_results
    self.messages.append({"role": "user", "content": tool_results})
return "(hit the main loop turn limit before finishing)"
```